**Installed Claude Desktop and my offline .msix have the same version number. I can just provision the offline one over the top, right?**

No. When a Windows device has one installed package with the same `Version` as the offline package for Claude Desktop on third-party (3P), `Add-AppxProvisionedPackage` alone fails with error `0x80073CFB` ("The provided package is already installed"), and it also removes the standard package's provisioning.

Anthropic's `Install-Claude.ps1` won't do the swap either. If the package is provisioned, it prints "Nothing to do.", exits with code 0, and leaves the standard package in place, so a zero exit code doesn't mean the offline package went on.

Follow the separate procedure for replacing a package when versions match, and complete it on one device first.